Higher effort levels in Claude Code often lead Claude to begin by creating a plan, according to Lydia Hallie's July 7, 2026 article on claude.com. The effort level, which sets how much work Claude does on a request, influences the depth and breadth of that plan. The plan is not frozen in place. As results from its actions come in, Claude updates the progress it has made and how certain it is of the accumulated result.